**Request controls on Claude Haiku 5.5**

Developers who are used to tuning sampling parameters need a different habit with Claude Haiku 5.5 (`claude-haiku-5-5`). The three parameters `temperature`, `top_p` and `top_k` should be omitted from its requests. Code shared with other models ought to drop those fields whenever it targets this one.

The control that developers do adjust is thinking depth. Claude Haiku 5.5 uses *adaptive thinking*, and the feature is on by default. Under adaptive thinking the model itself determines when to think and how much. The developer influences that judgment through the `effort` parameter, whose default on the Claude API is `medium`. This differs from *extended thinking*, the manual `budget_tokens` mode of earlier models. Thinking blocks from Claude Haiku 5.5 carry a restriction: they work only in the account that produced them or in an account linked to it.

Effort also affects speed. Claude Haiku 5.5 is rated fastest in comparative latency among current models, yet actual latency depends on thinking effort as well as on the length of the prompt and of the output. The recommended levers for quicker responses follow from this: select a suitable model and effort level, shape the prompt, and stream the output. A routing subagent that returns a single label is a natural place to test how effort changes response time.

Two size boundaries complete the picture. Prompt caching on Claude Haiku 5.5 requires a prompt of at least 512 tokens. Output is capped at 128K tokens on the synchronous Messages API, and reaches 300k tokens only on the Message Batches API with the beta header `output-300k-2026-03-24`.